**Sums, filters and counts belong in code**

Look at how an agent's job finishes. A task that closes by totaling values, filtering records or counting them gains the most speed on the Claude API when a script does that step, because code handles it better than the model. A task with a handful of tool calls and small results gains little, which is why the November 2026 latency cookbook excluded this lever from its final sweep for a claims desk agent. The lever is programmatic tool calling, in which a model-written script calls your tools. Skip it also when the model must read each result before choosing the next call.